When the platform itself stops issuing new model requests because a dollar amount has been reached, the mechanism at work is a Claude Managed Agents session budget. It covers a single session, its amount is given in cents (`"2500"` means $25.00), and the session pauses as `idle` with `stop_reason: budget_reached`. The request that crosses the cap still completes. When the model instead receives a token figure as guidance for pacing one agentic loop, the mechanism is the Messages API's `task_budget`, which is advisory and not a hard cap.